Medicaid provider policy in some states is written into regulation and served as web pages. In Kentucky, 907 KAR regulations in HTML sit alongside Provider Type Summary PDFs. For Oklahoma, roughly 85 per-specialty HTML Parts make up OAC 317 Chapter 30, and a Provider Billing Manual PDF goes with them. Oregon relies on the HTML divisions of OAR Chapter 410 and offers no provider manual at all. These observations come from the state scrape checklist, `STATES.md`, kept in the fraud-detection skill of Anthropic's `anthropics/healthcare` repository.